Submitting was the easy half for a grant-writing tool built in Go. Its developer already sends proposal drafts to Claude as a batch with a beta enabled, through `client.Beta.Messages.Batches`. The code that waits for the job to finish and collects the drafts was copied from an older, non-beta job, and it still names the standard types.

For a beta batch on the Message Batches API, the Claude Go SDK wants the `Beta` twins on the reading side as well. Three substitutions cover polling and successful results:

- `BetaMessageBatchGetParams` replaces `MessageBatchGetParams` when checking the batch's status.
- `BetaMessageBatchResultsParams` replaces `MessageBatchResultsParams` when requesting the results.
- `BetaMessageBatchSucceededResult` replaces `MessageBatchSucceededResult` as the type of a request that succeeded.

The params struct is still passed after the batch ID even when it is empty. Results can arrive in any order, so the drafts are matched to proposals by `CustomID`.